The Claude Code CLI is the tool for moving tasks between a terminal and the cloud, and it must be signed in to the same claude.ai account as the cloud sessions involved. With it you can start new cloud sessions from the terminal or pull cloud sessions into the terminal to continue locally. A cloud session runs on cloud infrastructure, so it persists even if you close your laptop, and you can monitor it from anywhere, including the Claude mobile app.